Every night a music streaming startup regenerates descriptions for thousands of playlists with Claude Sonnet 5. The founders want to spend fewer tokens, they can accept somewhat less polish, and they only need the description itself, with nothing beyond what the prompt requests.

Setting the Claude API's effort parameter to `medium` fits. Effort balances intelligence against token spend and defaults to `high` on Claude Sonnet 5. The `medium` level is good for cost-sensitive use cases that need to reduce token usage while trading off intelligence.

Claude Sonnet 5 also respects effort levels strictly, especially at the low end. At `medium` and `low` it scopes its work to what was asked and doesn't go beyond the request, which helps latency and cost. So if the startup wants a tagline as well as a description, the prompt should ask for both.